A youth soccer league's app has an agent produce fixture spreadsheets. The volunteer who maintains it wants to know which revision of the spreadsheet know-how the agent gets when none is named, and whether it can be held steady through the season.

In Claude Managed Agents, that is controlled by the `version` field of each entry in the agent's `skills` array, passed to `client.beta.agents.create()`. The field is optional and defaults to `"latest"`, so these two references to Anthropic's pre-built Excel skill mean the same thing:

```json
{"type": "anthropic", "skill_id": "xlsx"}
```

```json
{"type": "anthropic", "skill_id": "xlsx", "version": "latest"}
```

To stay on one revision, the volunteer sets `version` to a specific version number. That option applies to entries with `type: "anthropic"` just as it does to `type: "custom"` entries, which point to skills created through the Skills API.